**Scope of the `check-mail` command in self-hosted Managed Agents**

`check-mail` covers the settings errors that involve mail on a self-hosted Claude Managed Agents server, such as `the server answered 535` or `must be one plain email address`. The server log has those same messages and the other settings errors too, including `a key is written twice`, `console.url is not an https URL`, and `console.url carries a path`. On Docker Compose, read the log with:

```
docker compose logs migrate cma-server
```